The `stopSequences` builder method on `MessageCreateParams` makes a compact illustration of value overrides in the Anthropic Java SDK. The Claude API documents this parameter as a list, and the request below supplies the string `"STOP"` by wrapping it in a `JsonValue`. Documented JSON body parameters can be given an undocumented or unsupported value this way, apart from `model`, `maxTokens` and a non-null `thinking` value on a Messages request.

```java
MessageCreateParams params = MessageCreateParams.builder()
    .maxTokens(1024L)
    .addUserMessage("Hello, Claude")
    .model(Model.CLAUDE_OPUS_5_6)
    .stopSequences(JsonValue.from("STOP"))
    .build();
```